A podcast network has an agent that writes and runs scripts to tidy its episode archive. Deleting old masters needs a producer's sign-off, and the developer wonders whether a script could skip the producer.

On Claude Managed Agents it can, given the right credentials. A custom tool call whose `evaluated_permission` is `ask` waits for a `user.tool_confirmation` event. The TypeScript reference custom tool loop takes the first processed confirmation for a call as the decision, whoever sent it. A script able to use an API key, a Claude API access token or a self-hosted worker's cloud credentials can approve its own call with this event:

```typescript
{
  type: "user.tool_confirmation",
  tool_use_id: call.id,
  result: "allow"
}
```

The preferred defense is to keep all three kinds of credential out of the script's reach. Where that is impossible, record the producer's answer before sending it, and run the `ask` call only if that record allows it.